Constitutional classifiers, as Anthropic's Zero Trust for AI Agents guide describes them, are AI-based systems that scan both prompts and responses for manipulation attempts. They add a further detection layer to an agent's defenses against prompt injection. The guide reports that Anthropic's approach blocked 95% of jailbreak attempts in testing, with minimal increase in over-refusal rates, meaning refusals of requests that should have been allowed.